**Q: Since a message thread already keeps my conversation on the server, I get prompt caching automatically, right?**

No. Message threads (Messages API beta, header `message-threads-2026-08-12`) let you send only the new messages each turn, but they don't cache anything for you and don't change pricing.

To cache each turn, send a top-level `cache_control` on every request of the thread, both the create request and each continue request. The API applies it to the last cacheable block of each request's `messages`. Top-level `cache_control` is a fixed field of the thread, so keep it the same throughout. Changing a fixed field returns a 400 `thread_fingerprint_mismatch`, and you then either restore the field or start a new thread.